Kwame, a support-tools developer, has finished running his test questions through Claude. Printing the results variable gave him one dense run of text, and he cannot tell where one answer ends and the next begins.

The Python evaluation pipeline in the Claude Academy course "Claude with Amazon Bedrock" inspects results with formatted JSON output. Here `results` is the list returned by `run_eval`, the function that processes the whole dataset:

```python
import json

print(json.dumps(results, indent=2))
```

The printout is an array of objects, and each object represents one test case execution. Every object contains Claude's output under `output`, the original test case definition under `test_case`, and the grade under `score`. Kwame should keep two things in mind as he reads. Claude's output tends to be quite verbose when the prompt has no formatting constraints, and the score is a fixed 10 while the course's placeholder grading is still in place.